Shoppers at an online bicycle-parts store type what they need, such as "brake pads for wet commutes," and the site prints whatever paragraph Claude writes back. The developer wants customers to see only real catalog entries, so that the finder counts as a non-promptable offering, one with limits that the product enforces.

The guardrail that fits is to return your own data in place of free text. With structured outputs, a Claude API feature in which the response follows a schema, Claude returns values that the store's code looks up, such as product IDs. The code fetches each matching catalog entry and shows that, which restricts what end customers can see.

Two cautions apply. An open text field in the schema isn't a limit. A customer-managed key also turns off or changes some features, including structured outputs with some models, so check that first if the store uses one.